**Reserved prefixes `mcp__` and `ant__` for new custom tools**

`mcp__` and `ant__` can't begin the name of a new custom tool in Claude Managed Agents (beta). The names of the built-in agent tools are also off limits: `bash`, `read`, `write`, `edit`, `glob`, `grep`, `web_fetch` and `web_search`. A request that defines a new custom tool in violation of either rule returns a 400 error. A name such as `get_weather` satisfies both.